`enduser.id` is the value that identifies the developer in what Claude Code sends to an organization's OpenTelemetry collector. With in-app Workforce Identity or Entra ID sign-in set up in the Enterprise Admin Console, Claude Code 2.1.345 and later fills it with the name from the in-app sign-in if the token names the developer, and otherwise with the email address of the developer's Claude account, unless **End-user attribution** is off. While developers use their own credentials, it holds that email address. Claude Code sets the value at start, so the name appears from the start after a developer's first `/login`.